Oksana, a platform engineer, is happy with the background vulnerability checks in her Claude Code sessions. She wants one model for the frequent check after each reply and possibly another for the deeper check on commits. Switching the model she chats with is not the control she is after.

Claude Code's security-guidance plugin has its own settings for this. By default, both of its model-backed reviews run on a Claude Opus model. Two environment variables change that, one for each review:

| Variable | Review it controls |
| :- | :- |
| `SECURITY_REVIEW_MODEL` | End-of-turn review of the diff from Claude's latest turn |
| `SG_AGENTIC_MODEL` | Agentic commit review, run when Claude commits or pushes |

Oksana can set `SECURITY_REVIEW_MODEL` alone and leave the commit review on its default, or set both. The per-edit pattern check involves no model, so neither variable concerns it.